# Decision guide: from the facts to the flags in a termination review

The termination-review skill of the employment-legal plugin (anthropics/claude-for-legal) has Claude gather basic facts in Step 1 and scan for high-risk flags in Step 2. Step 1 asks for the employee's name or role, work jurisdiction, reason for termination, length of employment, age, planned date, and whether others are being let go in the same decisional unit or program. The guide below follows the skill's default flags.

**If the stated reason is performance** (the other listed reasons are misconduct, RIF and position elimination), look for a performance improvement plan, written warnings or documented feedback. Their absence creates what the skill calls a "Why now?" problem.

**If a colleague does the same thing and is staying,** the skill sees a disparate treatment risk.

**If an offer letter, handbook or any writing promises a process that is being skipped,** the risk is breach.

**If the employee recently complained** to HR, an ethics hotline or a regulator, the risk is a retaliation claim.

**If the employee raised concerns about illegality, safety or fraud,** federal and state whistleblower statutes are implicated.

**If the employee is on or recently back from protected leave** (FMLA or state equivalents, disability, parental, military), the risk is leave-law interference or retaliation.

**If a protected class was recently disclosed or became visible,** for instance through a pregnancy announcement, religious accommodation request or disability disclosure, the risk is a discrimination claim.

**If a release is planned,** age matters for older-worker protections, and the decisional-unit answer matters for group-termination release rules.

Whatever the findings, the write-up opens with the role-dependent work-product header from `## Outputs` in the plugin's CLAUDE.md and follows the format of the seed termination memos referenced there, where one exists.